**Comparing three skills that work on existing material**

Three skills in the Claude marketplace plugin Social Posts Skills - Automations.app examine material that already exists. All three concern organic social content, that is, posts that are not paid advertising. They differ in what they take in, what they are after and what they do, as their marketplace descriptions show.

| Skill | Material | Concern | Action |
|---|---|---|---|
| `social-accessibility-review` | Post copy, visual briefs, captions | Clear, inclusive, understandable content | Reviews and provides actionable corrections |
| `social-link-cta-review` | Post copy, link intent, destination, tracking plan | A clear, honest next action | Assesses whether these elements support that action |
| `social-community-reply-drafts` | Supplied comments | Respectful, human-reviewed responses | Triages, then drafts public replies or private follow-up suggestions |

The first two overlap on post copy but put different questions to it. The accessibility skill asks whether the wording, along with the visual brief and captions, is clear, inclusive and easy to understand. The link skill, whose name uses CTA for call to action, asks whether the wording agrees with the link's purpose, its destination and the plan for tracking it, so that the reader's next step is plain and honest.

The third skill starts from comments instead of posts, and it is the one that drafts responses. Its description states that it works without sending or moderating content, and its public replies are meant for human review.

One statement in the listing applies to all three: the plugin is instruction-only, with no built-in network client and no built-in telemetry.